**I coach a kids' football side on weekends, and a friend mentioned the Certificate Maker plugin for Claude. I assumed something like that would only be aimed at offices and HR people. Am I wrong?**

That assumption is mistaken. The Claude marketplace listing for Certificate Maker names four kinds of group it is meant for: "a sports club, a class, a course or a team at work." A workplace team is just one of them, and a sports club comes first, so your football side fits the stated audience. A teacher with a class or someone running a course is covered as well. For any of these groups, the plugin turns a list of names into certificates to print, with one finished page for each person in the same design.